**When to use meta-summarization with Claude**

Meta-summarization, the method of summarizing a document chunk by chunk and then merging the chunk summaries, becomes essential in two cases: when a document exceeds Claude's context window, and when multiple related documents are summarized together. It isn't strictly necessary for a document that fits entirely within the context window. Even so, the technique often captures additional important details in the final summary that a single-summary approach missed.